Someone reviewing a skill's test results case by case sees the task prompt, the files produced (inline where they can be rendered) and a textbox that saves comments automatically during typing. Pass/fail results for assertions sit in a collapsed Formal Grades section, provided grading was run. In the second and later iterations, the last round's output appears collapsed and the reviewer's earlier comments appear under the textbox. All of this is on the "Outputs" tab of the eval viewer that comes with skill-creator, a skill in Anthropic's claude-plugins-official repository.